**Web fetch and website publishers**

Claude's web fetch tool (`/v1/messages` with `web_fetch`) places fetched web content in the Messages API response. It is eligible for zero data retention (Legacy ZDR and the beta Enterprise Frontier Safeguards ZDR) but not for HIPAA readiness. With `web_fetch_20260209` and later, ZDR eligibility holds only when dynamic filtering is off:

```json
"allowed_callers": ["direct"]
```

Separately from Anthropic's handling, the publishers of the fetched websites might retain request data, such as fetched URLs and request metadata, according to their own policies.